Local is the default execution environment in Claude Code; an execution environment is the machine where Claude edits files and runs commands. With Local, code runs on the user's own machine, and Claude Code has full access to that user's files, tools, and environment. The other three environments, Cloud, SSH, and Remote Control, are the alternatives to this default.